# Worked Example: Planning a Week Around Claude Pro's Weekly Limit

Dana subscribes to the Claude Pro plan on a Monday and wants to know when her weekly usage limit will refresh.

**Her first guess:** the week runs from Monday to Monday, because that is when the subscription began, or else it starts with her first message.

**The actual rule:** neither guess is right. Each account is assigned a fixed weekly reset day and time. That schedule holds no matter when the subscription begins or when the person starts using Claude. Dana opens Settings > Usage, which displays the next reset time, and suppose it shows a time on Thursday. Thursday at that time is then her reset point every week, and each cycle brings her full weekly allowance.

**Estimating messages:** Dana next tries to convert the allowance into a message count and finds that no single number works. How many messages she can send on Pro shifts with message length, attached files included, with how long the current conversation has grown, and with the model or feature she uses. Her plan to review lengthy attachments on Wednesday may not yield the same count as Tuesday's brief questions.

**Leaving a margin:** Anthropic may apply further limits at its discretion to manage capacity and keep access fair for all users. Examples include weekly and monthly caps, or limits on model and feature usage. Uninterrupted service isn't guaranteed, so Dana schedules her largest task ahead of its deadline.